**After editing `~/.claude/settings.json` on a Claude Desktop SSH host**

A change to `~/.claude/settings.json` that adds proxy or CA certificate variables on the Linux remote machine is followed by up to three steps in Claude Desktop, taken in order:

1. Resend your message to Claude in the SSH session.
2. Start a new session if the resent message still fails.
3. If the new session fails as well, check whether another file on the remote machine sets a proxy or CA variable.